Marta maintains an older billing service and knows it has bugs that predate her branch. She runs `/code-review high` in her Claude Code terminal on Claude Opus 5.5 and sees nothing about them, so she wonders whether the review missed them.

The silence can come from a default. Below `max` effort on Fable models and Claude Opus 5.5 or later, `/code-review` hides pre-existing bugs (bugs the change leaves as they were) and nits (minor issues). A nit or pre-existing bug still appears if Claude marks it as a security problem or a `REVIEW.md` violation.

The default applies in the terminal. From Claude Code v2.1.347 it also applies with `claude -p` and the Agent SDK, and from v2.1.348 in the VS Code extension, the desktop app and cloud sessions. Marta can see the hidden findings by running `/code-review --include-nits --include-pre-existing`.